Aisha handles seasonal promotions for an outdoor gear retailer. For autumn she wants to reuse last spring's refer-a-friend setup, swap the old reward for a new one, and change which webhooks are attached. She checks whether Claude has the means to make those changes in GrowSurf.

The GrowSurf plugin for Claude, listed in the Claude marketplace, includes six tools for creating and configuring campaigns. `growsurf_create_campaign` and `growsurf_clone_campaign` cover starting a campaign or cloning an existing one, which matches her plan to reuse spring's. Rewards have a pair of tools: `growsurf_create_campaign_reward` and `growsurf_delete_campaign_reward`. Webhooks have a matching pair: `growsurf_create_campaign_webhook` and `growsurf_delete_campaign_webhook`. Aisha would connect her GrowSurf account, choose the program, and then ask Claude for the changes.